Grading starts when a teacher uploads a stack of essays, and the homework platform's backend makes two calls to Claude Managed Agents: one creates a session, and a second sends the task. If the worker crashes between them, a session exists with nothing to do.

One call is enough. On July 22, 2026, session creation began accepting an `initial_events` list:

```
POST /v1/sessions
```

The list holds up to 50 events, and the types it takes are `user.message` and `user.define_outcome`. When `initial_events` is non-empty, the agent loop starts in that same call, so no separate send-events request is needed to start work.

The backend can place the grading request in `initial_events` as a `user.message` event and delete its second call. It has to keep the list at 50 events or fewer.